Developers who want Claude to work with tools through the API can study the topic lesson by lesson on Claude Academy. The sequence moves from tool functions and tool schemas to message blocks and tool results, then to multi-turn conversations with tools, multiple tools and fine grained tool calling. Two specific tools, text edit and web search, each have a dedicated lesson. This is the "Tool use with Claude" section of "Building with the Claude API".